Participants in Model Context Protocol (MCP) groups held mismatched expectations about outputs and commitment because the difference between Working Groups and Interest Groups was not always clear to them. Community members were also unsure who should take part and at what level, a problem labeled participation confusion. A further concern, scope creep, was that groups lacking explicit boundaries might drift into other groups' areas or outside their mandate. All three issues were among the reasons for SEP-2149, "MCP Group Governance and Charter Template", which was created 2025-01-15 and has Final status.